A geology graduate student opens a fresh notebook to try sending field photos to Claude. Some are on her laptop, others are hosted online, and she would like to see each picture inline before asking about it. Her first import fails because nothing is installed yet.

The notebook for the Claude Cookbook image tutorial (March 3, 2024) sets up everything with one cell:

```python
%pip install anthropic httpx IPython
```

Each package has its own job. `anthropic` is the Anthropic Python SDK, used to call the Claude API. `httpx` downloads pictures that are available only at a URL. `IPython` supplies `IPython.display.Image`, which previews a picture in the notebook, from either a file or a link:

```python
from IPython.display import Image

Image(filename="outcrop.jpeg")
```

For an online photo, she previews it with `Image(url=IMAGE_URL)`, where `IMAGE_URL` is the picture's address.